**Giving Claude context that can be reused**

A person who brings Claude into everyday work may want to give it context that serves more than once. Claude has two features for that need, and they are called Projects and Skills. Anyone who wants guided instruction on them can find it in Claude 101, the Claude Academy course, which lists the use of both among the abilities a learner should have by the end.